Adding to the end of a Claude conversation leaves the history in front of earlier thinking blocks as it was, and so two ways of inserting text after a tool round are equally safe for preserved thinking. One is a `text` block after the final `tool_result`; the other is a mid-conversation system message holding a harness reminder. Being safe for the check does not guarantee being obeyed, though. A loop that attaches a reminder to every tool result may find Claude Sonnet 5.5 ignoring it, so skip per-result reminders on that model.